**Q: Using `drop_block` on Claude Sonnet 5.5. How can I tell that a thinking block was actually discarded?**

Check `input_transformations` in the response. With `thinking.block_binding.prefix_mismatch_behavior` set to `"drop_block"` (beta header `thinking-binding-controls-2026-08-01`), the Claude API drops a thinking block whose earlier conversation was edited and records the drop there. In the Python SDK, where `response` comes from `client.beta.messages.create`:

```python
print(response.to_dict().get('input_transformations'))
# [{'type': 'thinking_dropped', 'path': 'messages.1.content.0', 'reason': 'prefix_binding_mismatch'}]
```

The `type` of `thinking_dropped` says what happened, `path` points to the removed block in your request (here the first block of the second message), and the `reason` of `prefix_binding_mismatch` says the content before the block had changed. When such an entry appears, Claude answered without that block's reasoning.